A freelance translator named Oleksandr borrowed a ready-made Claude skill, adapted it, and hit an error. He also has a broader question about how skills work, and he isn't sure whether both belong in the same place.

They go to two places, according to Anthropic's Complete Guide to Building Skills for Claude. The public GitHub repository anthropics/skills holds Anthropic-created skills that users can customize, and bug reports go to its GitHub Issues at anthropics/skills/issues. A report should include three things:

- the skill name
- the error message
- the steps to reproduce the problem

General technical questions have a different home, the community forums at the Claude Developers Discord. Oleksandr therefore files an issue that names the skill, quotes the error text and lists what he did to cause it. He posts his wider question on Discord.